A nightly sync job that resends an unchanged secret for a Claude Tag Bundle credential still leaves a trace in the beta Claude Tag API (Claude Enterprise organizations only). Ordinary requests that alter nothing cause no write, but sending the secret always moves one field, `updated_at`. The Java and PHP SDKs call it `updatedAt`, and C# and Go call it `UpdatedAt`. The same job will get `404` for the stored credential ID after someone replaces the secret in claude.ai.